**Could someone post a known-good Python call for Claude Sonnet 5.6, including how to print the answer?**

This Messages API example for the Python SDK follows the request rules of Claude Sonnet 5.6:

```python
client = anthropic.Anthropic()

response = client.messages.create(
    model="claude-sonnet-5-6",
    max_tokens=4096,
    messages=[{"role": "user", "content": "..."}],
    output_config={"effort": "medium"},
)

print(f"Stop reason: {response.stop_reason}")
for block in response.content:
    if block.type == "text":
        print(block.text)
```

The request has no `thinking` field, sampling parameters, or prefilled assistant turn, and `output_config` sets effort, which governs how much the model thinks. The loop prints `block.text` only for text blocks because a `thinking` block can come first, which breaks `content[0].text`. Checking `response.stop_reason` is useful because thinking counts toward `max_tokens`, so a response can stop before producing any text.